A C# application talking to the Claude API may need to give a new system-level instruction several turns into a conversation, for example asking a code reviewer to start including type annotations. The way to do this in the Claude C# SDK is to leave the request's `System` value alone and put the instruction in the message list itself. The entry that holds it is a `SystemMessageParam`.

```csharp
List<MessageParam> messages = [new UserMessageParam { Content = "Review process() in utils.py." }];
messages.Add(new SystemMessageParam { Content = "From now on, include type annotations." });
```